**Brackets or no brackets? I can never remember how the Anthropic Python SDK wants multiple middleware.**

It depends on where you attach them. Middleware functions, which run around each request and response, go in a list when you build the client. When you add them for a single request, each one is its own argument:

```python
# At client creation: a list
client = Anthropic(middleware=[first, second])

# For one request: separate arguments
scoped = client.with_middleware(first, second)
```

The two lines show the two forms side by side, with `first` and `second` standing for your own functions. `with_middleware()` gives you a copy of the client, in which the client's middleware precedes whatever you added. That copy shares its HTTP client with the original, so it must stay unclosed.